Pre-closing actions in an M&A deal include votes and approvals as well as consents, so the record passed to a closing checklist needs room for both. A consent is described with `counterparty`, `guarantor`, `conditions` and `notice_deadline`. A corporate action uses `approval_body`, `approval_threshold` and `statutory_or_charter_source`. Timing is captured by `estimated_time_to_complete` and `must_occur_before`. These nine fields sit alongside the required ones in the handoff schema, the format through which upstream skills feed the closing-checklist skill of the corporate-legal plugin in Anthropic's claude-for-legal repository.